A marketing-report chatbot fetches campaign data through Claude's scripts, but every follow-up question seems to begin in an empty workspace. The developer has been sending each request without any reference to the earlier one's environment.

Programmatic tool calling, where Claude's code calls your tools, uses the same containers as the Claude API's code execution tool (version `code_execution_20260120` or later). Each request gets a new container unless it reuses an existing one. The response's `container` field returns the ID and an `expires_at` timestamp:

```json
{
  "container": {
    "id": "container_xyz789",
    "expires_at": "2026-01-20T14:30:00Z"
  }
}
```

Passing that ID back on the next request keeps state. In the Python SDK, where `messages` and `tools` are the app's conversation and tool list:

```python
response = client.messages.create(
    model="claude-opus-5-6",
    max_tokens=4096,
    container="container_xyz789",
    messages=messages,
    tools=tools,
)
```